# How to connect a self-managed GitLab server to Claude Tag

Claude Tag reaches GitLab through a connector, which holds a personal access token belonging to a GitLab account created for Claude. A team that runs its own GitLab instance can use this connector, provided the instance is reachable from the public internet. In an Anthropic-hosted environment, an instance on a private network with no public address can't be connected, so confirm this before creating accounts or tokens.

You need the **Owner** role or the **Claude Tag Admin** permission in your Claude organization to add a connector.

1. Go to **Organization settings > Claude Tag**. Under **Claude's access**, select the **Claude's connectors** tab and click **Add**.
2. Search for **GitLab** and select it, which brings up the **Connect GitLab** form.
3. Paste the token into **Claude's personal access token**.
4. Open the **Advanced** tab. Under **Allowed websites**, `gitlab.com` is preset for GitLab SaaS. Add your own instance's hostname there, for example `gitlab.yourcompany.example.com`, because a self-managed host is not filled in for you.
5. Click **Connect**.

The first GitLab token added from the **Claude's connectors** tab is on in every workspace and channel once saved. A later token starts off everywhere until you choose its places under **Assign access** on GitLab's page.

To see whether the connector is active where you need it, go to a channel where GitLab applies and send:

```
@Claude what can you access from this channel?
```

Claude's reply should include GitLab.